Late on a Thursday, a junior litigation associate is told that a memo and a supporting brief are due for partner review on Monday. He has a blank page and a folder of the firm's earlier work that he has no time to read end to end.

The drafting feature of Harvey, a legal AI platform powered by Claude, is aimed at this starting point. As its Claude Marketplace listing describes it, a lawyer asks Harvey for a first draft of any legal document: a contract, brief, memo, or filing. Harvey draws from the firm's precedents and adapts to the matter, "so lawyers start with something real." The associate would ask for the memo and the brief, and what the listing promises him is a first draft of each to work from.